**Keeping a reminder visible across tool calls**

Whether Claude keeps receiving a one-turn reminder depends on whether a user message gets added. When an application runs tools itself, it returns results in a `user` message, which clears the reminder, so the application must append it again after each `tool_result` message. When tools run in a server-side loop, or an assistant turn paused with `pause_turn` is continued, no user message appears and the original reminder goes on rendering. Assistant turns alone never clear a turn-scoped system message, the Claude Messages API beta set by `clear_at: "next_user_message"` with the header `mid-conversation-system-clear-at-2026-08-21`.